**Four chat privilege levels in Zoom webinars**

Webinar chat in Zoom has its own permissions, expressed as a number from 1 to 4. At 4, chat reaches everyone publicly and privately, while 3 covers everyone publicly, 2 limits it to the host and panelists only, and 1 allows no one. An app built on the Zoom Meeting SDK reads the current number with `client.getChatClient().getPrivilege()`, as shown in the Zoom plugin's Meeting SDK webinars reference in anthropics/knowledge-work-plugins.

```javascript
// Get chat privilege
const chatClient = client.getChatClient();
const privilege = chatClient.getPrivilege();

// privilege values:
// 1 = No one
// 2 = Host and panelists only
// 3 = Everyone publicly
// 4 = Everyone publicly and privately
```